The basic capabilities of Claude Opus 4.6 come down to two limits and two input types. Its context window is 1M tokens, and its output is capped at 128K tokens on the synchronous Messages API. As input the model takes both text and images, while everything it returns is text. The 128K figure is specific to synchronous requests, since the Message Batches API has a higher limit in beta.